A reviewer on a drug discovery team wants to understand what happens between the start of a design step and its result when the work runs on Kubernetes, and where to find the logs afterwards.

In Route B of Binder Gauntlet, the binder design plugin in Anthropic's anthropics/life-sciences repository, the file `gpu-job.example.yaml` is the shape of one GPU step. The Claude Code session copies it for each step, fills in the name, command and resources, and applies it to the cluster. It then waits for the Job, either with `kubectl wait` or by polling `kubectl get job`. Once the step ends, the session saves the output of `kubectl logs` under `jobs/` in the user's working folder and reads the result. The reviewer finds the saved logs in that `jobs/` folder. The README notes that this route has not yet been run on a customer's cluster.